**Q: I assumed the three cart-editing tools in the commerce-agents storefront-mcp-server all follow the same rule. Do they?**

They don't. All three are gated writes, but the conditions differ. Provenance here refers to the record that the server's executor keeps per connection, which `search_products` and `get_product_details` write to. Items from `get_orders` count as provenance too.

- `add_to_cart` is provenance-gated and capped.
- `update_cart_item` needs either provenance or cart membership, and it is also capped.
- `remove_from_cart` needs provenance or cart membership, and the README lists no cap for it.

So cart membership is an accepted alternative for updating and removing, while the README lists only provenance as the gate for adding. The anthropics/commerce-agents file `docs/safety.md` lists what the executor enforces.